Chat only is one of three configurations that a Claude Enterprise organization can have after enabling HIPAA. The other two are Claude Code and Cowork (local mode), and unified. Under chat only, the Business Associate Agreement (BAA) with Anthropic covers chat. It does not cover Claude Code (local mode) unless the organization has zero data retention (ZDR) for Claude Code. It also does not cover Cowork (local mode), Claude Code cloud sessions, scheduled tasks in the cloud, Remote Control, or Cowork in the cloud. Unified Claude, which combines chat and Cowork, is not available.